Off by default, the state that limits Claude Tag to approved Slack channels, reaches further than the unapproved channels. The steps that produce it turn Claude off in channels that are in use and in group direct messages. They might also turn it off in an approved channel that is shared across a Slack Enterprise Grid. One-to-one direct messages aren't covered. For limiting those, or a Grid's shared channels, see "Limit Claude Tag to specific channels" in the Claude Tag documentation. The Claude Tag API used in these steps is in beta, for Claude Enterprise organizations only.